# Troubleshooting: my submission isn't showing in the Claude directory

**Symptom:** You submitted a plugin bundle or an MCP connector to the Claude directory, and people can't find or install it, or they don't see the newest version.

Look up the submission's status in the developer portal and match it below.

**Plugin bundle shows Approved.** Approval only means the version passed. Nobody can install a plugin until its status is Published. Read the status card to learn who publishes it, which may be you, an Anthropic reviewer, or the directory by itself.

**Plugin bundle shows Not live yet.** The submission has been marked published, but nothing is listed so far. Anthropic's directory team has to list it, so the next step isn't yours.

**Plugin bundle shows Delisted.** The plugin isn't visible in the directory. If you want it back, select **Relist plugin** to ask for that.

**Plugin bundle shows Published, but the new version is missing.** Published means that a version is live, which may not be your latest. The same card reports on any newer version, for instance that it is being scanned, is waiting with a reviewer, or didn't pass. The published version is unaffected when a newer one fails.

**MCP connector shows Approved.** Anthropic approved the listing, and it stays out of the directory until someone who can edit the listing selects **Publish**. Don't adjust the listing first unless you accept another review, because an edit made before publishing returns it to draft.